**Q: Claude Agent SDK, TypeScript. `query()` versus the `unstable_v2_*` calls: what's the structural difference?**

The difference is whether one call handles both input and output. V1's `query()` is an async generator of all messages: you pass it the prompt and iterate over the messages that it yields. The V2 Session API, whose functions start with `unstable_v2_`, splits that work in two. You call `send()` on a session to submit a message, and you call `stream()` on the same session to read the messages that come back.

```typescript
await using session = unstable_v2_createSession({ model: 'sonnet' });
await session.send('Hello!');
for await (const msg of session.stream()) { /* ... */ }
```

In V2, then, the loop iterates over `session.stream()`, while in V1 it iterates over the `query()` call itself.